**Can I send a draft reply to a Safety Case first?**

*Chatty question, sorry! I'd love to post a quick "looking into it" reply on a Safety Case and follow up later. We run Claude Models on Google Cloud (Anthropic managed). Any catch?*

There is one: responding to a Safety Case closes it. Hold off on calling the route until you have the response you want to give.

```
POST /v1/compliance/review/cases/{id}/respond
```

The caller needs the IAM permission `complianceReviewCases.update`. Among the predefined roles, only `roles/claude.admin` has it, so a Claude User or Claude Viewer receives an HTTP 403 error. Google Cloud writes the call to Admin Activity audit logs, unlike the Safety Cases API's read routes, which go to Data Access logs.